**I set `spinnerVerbs` to replace mode with an empty list to get rid of the Claude Code spinner words, but they still show up. Bug?**

That is the intended behavior. When `mode` is `"replace"` and the `verbs` array has nothing in it, Claude Code falls back to its built-in verbs.

The `spinnerVerbs` value is an object with two fields. `verbs` is an array of strings, and `mode` decides what happens to them: `"append"` mixes your verbs in with the built-in set, while `"replace"` displays yours and no others. For replace mode to change anything, supply at least one verb. An append configuration in `settings.json` looks like this, and changing `mode` to `"replace"` would limit the spinner to these two words:

```json
{
  "spinnerVerbs": {
    "mode": "append",
    "verbs": ["Pondering", "Crafting"]
  }
}
```